**Q: I keep clicking through the same tool permission prompts in Claude Code. Can my own logic make those decisions?**

Yes. Claude Code 2.0.45, released on November 18, 2025, added the `PermissionRequest` hook. It automatically approves or denies tool permission requests using custom logic that you supply, so your rules can answer a request that you would otherwise answer by hand. Version 2.0.54 (November 26, 2025) extended it, letting `PermissionRequest` hooks process "always allow" suggestions and apply permission updates. The 2.0.45 release also added support for Microsoft Foundry. To see whether your installation is recent enough, check the version:

```
claude --version
```